**Q: I save responses with `/copy` in Claude Code and have always left `response.md` where it lands. Safe to keep doing that?**

Not on v2.1.361 or later. The files that `/copy` saves go into Claude Code's temp directory, and from that version on Claude Code deletes them once they are older than `cleanupPeriodDays`. That setting is the same retention period that governs transcripts and other session data, and its default is 30 days.

To keep a saved file such as `response.md`, move it out of the temp directory to somewhere you manage, such as your project or a notes folder, before it reaches that age.